Aisha tracks spending for a team that reaches Claude through a cloud provider and works in the terminal. The developers rely heavily on helper agents, and she asks whether the short status updates about those helpers consume much usage.

Claude Code 2.1.327 reduced that consumption. The updates are subagent progress summaries, and the release changed how they are written in terminal sessions on three providers: Amazon Bedrock, Google Vertex AI and Microsoft Foundry. In those sessions the summaries are now written from short notes, not from the whole conversation. According to Anthropic's changelog, this uses far fewer tokens, the units of text that a model processes.

The change has two conditions: the session is a terminal session, and it runs on one of those three providers. If Aisha's team uses Amazon Bedrock from the terminal, its subagent summaries on 2.1.327 come from the short notes.